**Finding the output of a plugin eval**

After testing a Claude Code plugin, you get two result files: `report.html`, a self-contained report you can open from disk, and `aggregate-result.json`, which a CI script can parse. `claude plugin eval` (available from v2.1.269) produces them whenever a run includes one case or more. Keep this generated output out of git by listing `results/` in `.gitignore`. Both files land within the eval directory, `evals/` by default, under `results/<timestamp>/`.